A 30-second readiness check is the recommended first step for anyone new to the Leadfeeder plugin, which brings data on a website's visiting companies into Claude. The plugin's Claude marketplace listing tells newcomers to run it before asking for briefs, research, contacts or outreach drafts. To start the check, the user types "Set up my Leadfeeder brief" in Claude.